**New to batches. If Claude asks for a tool in the middle of a batch request, how do I send the result back so it can continue?**

You can't within the batch. Batch requests on the Claude API are single-shot, so there is no mid-batch tool loop, meaning no back-and-forth in which the model calls a tool, gets the result and carries on.

Sometimes a tool loop can be flattened into one batchable request by pre-fetching its inputs up front. If a report job always looks up the same records, for example, your code can fetch them first and place them in the request. This works only for some loops, and it is an architecture decision that changes how the model reasons, so validate the flattened version against your evaluation set.